**I've shipped frontend code for years and always test before showing anyone. Why does Anthropic's web-artifacts-builder skill have Claude present the artifact first?**

The reason given is latency. The web-artifacts-builder skill, from the anthropics/skills repository, tells Claude in general to avoid testing a claude.ai artifact upfront, because doing so adds latency between the request and the moment the finished artifact can be seen. Testing is deferred and conditional: Claude should test later, after presenting the artifact, if testing is requested or if issues arise. The order of the workflow reflects this, with sharing the bundled HTML file as step four and optional testing as step five. The advice is qualified with "in general", so it is a default, not an absolute ban.